**Q: Why can't Claude react to my fast tool's output while the slow one is still going? I run them in parallel, with plain tool results on the Messages API.**

Running them in parallel on your side doesn't change when Claude sees the output. With ordinary tool results, Claude gets none of a turn's results until the slowest call has returned. If `claude-opus-5-6` requests a quick lookup and a four-minute test run in one turn, the lookup's result waits four minutes too.

Async tools remove that delay. Answer the slow call immediately with a `tool_result` whose `status` is `"running"`, and send its outcome later in another `tool_result` for the same call. The wait tool has to be declared in `tools`.